**Did the seven-day setup token take down our MCP tunnel? (Claude Enterprise)**

*Requests through our tunnel started failing, and I noticed that the setup token expired ages ago. That has to be the cause, right?*

Look elsewhere, because a running install of a Claude Enterprise MCP tunnel doesn't need the setup token. That token only lets the setup component add, view, and revoke the tunnel's certificate authorities (CAs), and an Owner revokes it after setup anyway. If an expiry is behind the failures, three credentials are the candidates: the connect token that the tunnel client connects with, the server certificate that identifies your proxy to Anthropic, and the CA that signs that certificate. Requests fail when any one of these three expires, so check their dates.